A new user can try Anthropic's computer-use-best-practices demo without anything moving on their screen by running a task that relies on the headless browser tool alone. The prompt asks for three visits to https://en.wikipedia.org/wiki/Special:Random, one screenshot per visit, and a summary:

```bash
CU_ENABLE_COMPUTER_USE_TOOLS=false python -m computer_use \
  "Navigate to https://en.wikipedia.org/wiki/Special:Random three times, \
   take a screenshot each time, then summarize what you saw."
```

The command, with its `CU_ENABLE_COMPUTER_USE_TOOLS=false` prefix, is the safe first task in the demo's `first-run` skill in the claude-quickstarts repository.